Each entry in the client communication log template of Anthropic's `legal-clinic` plugin (Claude for Law School Clinics) has a summary, action items, a follow-up date and notes. The summary runs 2–4 sentences, and the follow-up date is filled in only if applicable.

```markdown
**Summary:**
[What happened, 2-4 sentences. Substance plus tone where it matters.]

**Action items:**
- [Item the student owes the client, with deadline]
- [Item the client owes the student, with expected timing]

**Follow-up due:** [date if applicable]

**Notes:**
[Anything that matters but doesn't fit above — language used, family dynamic observed, client anxiety level]
```